**Q:** Got a `Decode` error from the Anthropic Rust SDK. I figured that means the response is lost and I can't even log its ID. True?

**A:** Not necessarily. `CallError::Decode` is what a call returns when the response doesn't match the type that the SDK expects. The error has an `unvalidated()` method that lets you read the response one field at a time. It returns an `Option`, so check it first, and then read fields through methods such as `id()`, each followed by `?`:

```rust
match client.messages().create(params).await {
    Ok(message) => println!("{}", message.id),
    Err(CallError::Decode(error)) => {
        eprintln!("{error}");
        if let Some(message) = error.unvalidated::<Message>() {
            println!("{}", message.id()?);
        }
    }
    Err(error) => return Err(error.into()),
}
```

Note the difference: a validated message exposes `message.id` as a field, while the unvalidated one uses `message.id()?`. The SDK is in beta.